To check which encryption keys and storage buckets a Google Cloud project has for Claude on Google Cloud's Agent Platform, and what status each region is in, a caller sends a GET request to the path below, putting the project's number in place of `{project_number}`.

```
GET /v1/organizations/providers/google/projects/{project_number}/data_controls
```

The Claude API reference names this operation Get Google-Managed Project Data Controls and lists it under Providers, among the beta organization endpoints.